In Anthropic's anthropics/financial-services repository, the `/comps` command tells Claude to prioritize MCP (Model Context Protocol) sources, if they are available, when gathering data for a comparable company analysis. The operating metrics to collect are Revenue, Growth, Gross Margin, EBITDA and EBITDA Margin. On the valuation side it lists Market Cap, Enterprise Value (EV), EV/Revenue, EV/EBITDA and P/E. Additional metrics are added based on industry, with Rule of 40 for SaaS given as an example.